**I'm new to this: what URLs will Claude for Word call on our gateway?**

*My manager asked me to set up our LLM gateway for the Claude Office add-ins. We haven't changed any format setting in the manifest. Which routes do I need to open?*

With the format left alone, the add-ins (Claude for M365) use the default, `gateway_api_format: anthropic`. An LLM gateway serving that format must expose two endpoints:

```
POST /v1/messages
GET /v1/models
```

`POST /v1/messages` sends messages to Claude, and this one endpoint supports both streaming and non-streaming responses. `GET /v1/models` lists the available models. Both are required. The other two formats, `bedrock` and `vertex`, need different endpoints, so this pair applies only to the `anthropic` format.